Getting domain expertise to an agent in Claude Managed Agents (beta) means delivering skills, which are reusable resources on the filesystem, and two routes exist. A session can mount a GitHub repository and load skills from it. Alternatively, skills can be attached at agent creation by listing them in the agent's `skills` array, which C# and Go name `Skills`. Agents on Amazon Bedrock instead receive skills from folders, using neither a GitHub repository nor the Skills API.